**Pull request description: clear refused replies in the Python chat client**

*Problem.* Our client, built on the Anthropic Python SDK, prints Claude's reply as it streams. Safety classifiers inspect that reply along the way and can halt it for a possible policy violation, which is called a streaming refusal. Until now the half-finished text stayed on screen and went into the history as though it were a complete answer.

*Why we missed it.* We only watched for errors. A refused Messages API stream sends no error event and shuts down like any other stream. Its stop reason appears only at the very end, so that is where the check belongs.

*Change.* Once `stream.text_stream` is exhausted, we fetch the final message and branch on its stop reason:

```python
with client.messages.stream(
    model="claude-opus-5-6",
    max_tokens=1024,
    messages=messages,
) as stream:
    for text in stream.text_stream:
        print(text, end="", flush=True)
    response = stream.get_final_message()

if response.stop_reason == "refusal":
    messages.pop()
    print("\n[This response was stopped. Try rephrasing your message.]")
else:
    messages.append({"role": "assistant", "content": response.content})
```

*Notes for reviewers.*

- `messages.pop()` removes the user turn that was declined. Left in the list, it would cause further requests to the same model to be refused too.
- The assistant's content is appended only when the stop reason is something other than `"refusal"`.
- Events that were already delivered cannot be recalled by the API. Removing the visible partial text and putting a message in its place is the client's job.